The OAuth scope `org:admin` is the privileged scope used by the Claude API's organization-administration endpoints. It sits outside the default scope set, so an ordinary `ant auth login` in Anthropic's `ant` CLI does not ask for it. A login has to request it explicitly, and even then the outcome depends on the account: the server grants a privileged scope only if the user's role actually has it.